**Where does the Sentry token get attached to Claude Tag's requests?**

*Curious about the plumbing. I gave Claude Tag a Sentry token. Is it added from inside the sandbox?*

No, it's added outside. Claude Tag has a component called the Agent Proxy, and for the Sentry connector it injects the credential at the network boundary, outside the sandbox. So when Claude calls Sentry's HTTP API to fetch an error or stack trace, the Agent Proxy is what supplies the token you entered in the "Claude's auth token" field of the connect form. That token is Claude's own credential, preferably a Sentry internal-integration token.